The `error_code` field inside `error.details` tells a Claude Compliance API client how to proceed after a 403 `permission_error` on a delete in the new projects experience. Its two values lead to different actions:

- `organization_requires_own_api_key`: send the delete again with a Compliance Access Key that covers only the organization the project belongs to.
- `organization_compliance_restricted`: do not retry. If the content has to be deleted, contact your Anthropic representative.

Both values mean that an organization's compliance settings blocked the call, so the key's scopes are not the cause.